**When `!fork` can't be set up**

If Claude Tag (Claude in Slack) can't set up a fork requested with `!fork`, the command that continues a thread's conversation in a new thread, Claude answers with a note that only the requesting user can see. Nothing is posted in either channel: no new top-level message appears in the destination, and no link appears in the original thread. Other members therefore get no message from Claude about the attempt.